An escape-room operator's developer is staring at a page in the Claude Console. He needs the long secret string that lets his container connect the room-scheduling MCP server, but he hasn't fetched any value yet.

The string is the tunnel token for MCP tunnels on Claude Platform, a research preview feature. In the Docker Compose flow without programmatic access, nothing retrieves it automatically, so it is collected by hand in two clicks on the tunnel detail page:

1. Click the eye icon next to **Token**. This fetches the tunnel token.
2. Click the copy icon to copy it.

He then stores it in a shell variable for the remaining install steps, where the `cloudflared` container picks it up from the environment:

```bash
export TUNNEL_TOKEN='eyJ...'
```

The tunnel's **Domain** is on the same page and is needed in this flow too.